Helen is an Owner of her biotech company's Claude organization, which is on an Enterprise plan. Several analysts tell her they want to run data analyses and literature searches in their chats, and they ask who has to act first.

The feature is Claude Science, a set of plugins and interactive viewers for analyzing data, searching the literature, and exploring results in a chat. On Team and Enterprise plans, the first move belongs to an Owner. Helen opens **Organization settings > Claude Science**, at claude.ai/admin-settings/claude-science, and turns it on.

What each analyst does next depends on whether an Owner has already installed the plugins for that person. Anyone who doesn't have them yet goes to claude.ai/science and adds them there.